The `connector_name` filter on the Claude API's `GET /v1/organizations/analytics/connectors` (Claude Enterprise plan, `read:analytics` scope) is written `filter[]=connector_name:{value}` and matches case-insensitively. A display name such as 'GitHub MCP' also matches its normalized stored form, 'github'. Some rows hold an opaque connector id in `connector_name`; for those rows the filter also matches the connector's display name, found in `connector_display_name`.

```
GET /v1/organizations/analytics/connectors?date=2026-06-10&filter[]=connector_name:github
```